Late on a Friday, a moving company's admin wants to skip verification and just shut off the older of two servers that let Claude read crew schedules. Calls worked this morning, so he assumes the newer server is fine.

For a Claude Enterprise MCP tunnel, a remaining install is tested before the departing one stops. The single exception is when calls already fail on every install, which isn't his situation.

The test needs a member of the organization. That person finds the connector in their connector settings in claude.ai, clicks **Connect** to sign in, and asks Claude to use one of the connector's tools. The admin then reads the `mcp-proxy` log of an install that will stay. Either server can receive a request, so they repeat the test until that remaining install's log shows `request completed` with status `200` or `202`.